Claude Platform on AWS, used as the provider in Claude Desktop on third-party (3P), serves model inference and the model list from `aws-external-anthropic.<region>.api.aws`. With AWS sign-in and AWS profiles only, the firewall must also allow `sts.amazonaws.com` and `sts.<region>.amazonaws.com` for temporary AWS credentials, plus `oidc.<sso-region>.amazonaws.com` and `portal.sso.<sso-region>.amazonaws.com` for IAM Identity Center sign-in. Here `<sso-region>` is the region where IAM Identity Center is turned on, and it can differ from the workspace's region.